**Administrator's checklist: Claude Code 2.1.221 to 2.1.223**

Check these items when moving an organization across the releases of August 4 and August 6, 2026.

- **Marketplace policy.** Review `strictKnownMarketplaces` and `blockedMarketplaces` in managed settings. Version 2.1.223 (August 6) added `"owner/*"` wildcard entries, so one entry can allow or block all plugin marketplace repos belonging to a GitHub org.

- **Remote Control auto-start.** Look for repositories that enable it in `.claude/settings.json` or `.claude/settings.local.json`. After 2.1.222 (August 4) those files could no longer switch it on, though switching it off from them kept working. Users who want it enable it at user scope with `/config`.

- **Windows endpoint security.** Version 2.1.221 (August 4) changed startup to read process creation times with a native kernel32 call rather than spawning PowerShell. Security tools that gate `powershell.exe` stopped prompting for that step.

- **Gateway clients.** Confirm that requests send `model` as a string. Starting with 2.1.221, the Gateway rejected a non-string `model` value with a 400, where it had previously forwarded it.

- **Google Vertex AI.** Tool search was re-enabled there in 2.1.221 for Claude 4.5-generation and newer models. The change did not list earlier generations.

To confirm which release a machine has, run:

```
claude --version
```